**Chat on the left, browser on the right**

To talk to Claude on one side of the screen while it interacts with web pages and applications on the other, a developer can run a two-part interface supplied by Anthropic. Messages go into the chat at left, which carries a warning against ever granting access to sensitive accounts or data, and the browser environment sits at right. This layout belongs to Anthropic's computer use reference implementation, titled the Claude Computer Use Demo.